A team building on Claude Platform on AWS or directly on the Claude API can have a streamed response stopped by a safety classifier in either of two products, whichever model it picks. The behavior, known as a streaming refusal, carries beta status in Managed Agents, where the refused turn ends and the session goes idle. In the Messages API, where the stream ends with `stop_reason` `"refusal"`, its status is available rather than beta.